`ant apply --yes .`, run from a demo's directory in the claude-quickstarts self-hosted sandbox demos, creates Managed Agents resources from `agents/*.md`, `environments/*.yaml` and `memory_stores/*.yaml`. It records the IDs of those resources in `./claude-lock.json`. The `--yes` flag gets past the confirmation prompt when there is no terminal to answer it in, and the `--dry-run` form shows the plan first:

```
ant apply --dry-run .
ant apply --yes .
```